**Recovering pending prompts after a transport gap (Claude Agent SDK, TypeScript)**

After a gap in the transport, a host may need pending permission prompts and dialog prompts delivered to it again. Release 0.3.195 of the Claude Agent SDK for TypeScript introduced a method for this case, one that sends the initialize control request once more and redelivers those waiting prompts. The method belongs to `Query` and is called `Query.reinitialize()`.